**Which endpoint do I POST to in order to start a workflow run in Claude Managed Agents?**

There isn't one. With `"workflows": {"type": "enabled"}` in its `multiagent_20261001` block, a Claude Managed Agents (beta) agent starts a run itself when its `system` prompt says the task calls for one. Typical triggers are work with many pieces, parallel work, or a long task that should finish sooner. A workflow is a program the agent writes to run many agents in phases, and the server carries it out in the background as a run.

Your part is to write the prompt line, for example "start a workflow run when asked to scan a whole repository," and describe the work in a `user.message`. You then follow the run by its phases and can read each of its threads. Amazon Bedrock doesn't accept this type.